**Debugging "hook failed" in the transcript**

*Getting `PreToolUse:Bash hook failed`. How do I debug?*

In a Claude Code transcript, that message, or the similar `PreToolUse:Bash hook error: ...`, can mean that your hook script exited with a non-zero code unexpectedly. Command hooks receive JSON on stdin, so you can run the script by hand with sample input and look at its exit code:

```bash
echo '{"tool_name":"Bash","tool_input":{"command":"ls"}}' | ./my-hook.sh
echo $?  # Check the exit code
```

The first line pipes a sample Bash tool call into `my-hook.sh`, which you replace with your own script's name. The second line prints the code that the script exited with.